# Forward-only polling compared with a look-back window

Two designs can pull Security posture activities from the Claude Compliance API Activity Feed into a SIEM (security information and event management) system. Only the second collects them all.

**Forward-only polling** remembers a cursor, or raises `created_at.gte` after each run, and asks only for what comes next. The feed usually indexes an activity within a 1-minute lag, but any Security posture activity can show up later than that with a `created_at` already in the past. The poller has moved beyond that timestamp and never returns, so the activity is lost to it for good.

**A look-back window** rereads recent history every time: 4 hours on a frequent schedule such as every 5 minutes, and 15 days once daily, both through this loop:

```text
cursor = null
loop:
  if cursor is null:
    page = GET /v1/compliance/activities?{query}
  else:
    page = GET /v1/compliance/activities?{query}&after_id={cursor}
  for activity in page.data:
    if activity.id is not in stored_ids:
      store(activity)
      add activity.id to stored_ids
  if not page.has_more: break
  cursor = page.last_id
```

Here `{query}` holds the activity type filter, the window's `created_at.gte`, `order=asc` and `limit`. The cursor still exists, but it lives for one run. With `order=asc`, sending `last_id` as `after_id` fetches the next, newer page.

| | Forward-only | Look-back |
|---|---|---|
| Late activities | Missed | Read, up to 14 days late |
| Same activity returned in several runs | Avoided | Expected |
| State kept | A position | Stored IDs and daily start times |

The look-back design pays for completeness with overlap, which makes deduplication on `id` mandatory. An ID can leave `stored_ids` only once it was stored more than 16 days before the latest recorded start of a completed daily re-read.